Some of the PDF entry forms that a dog-show registration service receives have boxes to type into, and others are flat pages. The developer wants Claude to find out which kind it has before choosing a procedure.

A file bundled in an Agent Skill (a folder of instructions and scripts led by `SKILL.md`) can tell Claude to run a script and branch on its result. In Anthropic's PDF Skill example, `forms.md` does this. It first has Claude run a check from that file's directory:

```bash
python scripts/check_fillable_fields <file.pdf>
```

Depending on the result, Claude follows either the "Fillable fields" or the "Non-fillable fields" instructions. The fillable path begins with another script, run from the same directory:

```bash
python scripts/extract_form_field_info.py <input.pdf> <fields.json>
```

The developer can copy this shape: one check, then a labeled set of instructions for each outcome.